**Troubleshooting: errors from Archive Workspace (Claude API)**

*Applies to:* `POST /v1/organizations/workspaces/{workspace_id}/archive`, the Claude API call that archives a Workspace in an organization.

**First step for any failure.** Read `error.details.error_code` from the response body. The error codes that belong to this endpoint are delivered as the value of that field. A failure may also be one of the general HTTP errors, which every method of the Claude API can return.

**Symptom: HTTP 409 with `storage_attached_during_archive`.**

*What happened:* The archive did go through, so the Workspace is archived. While the archive was running, External Storage was attached to the Workspace, and that storage remains attached.

*Fix:* Send the archive request for the same Workspace a second time. The caller making this second request needs the `data-controls:external-storage:attach` permission, because archiving again with that permission is what detaches the External Storage.

*Common misreading:* Treating this 409 as a sign that the Workspace is still unarchived. The open issue is the attached storage.

**Symptom: HTTP 403 with `sandbox_egress_restricted`.**

This is the other endpoint-specific code of Archive Workspace. It pairs with status 403, and the value in `error.details.error_code` identifies it.

| `error.details.error_code` | HTTP status |
|---|---|
| `sandbox_egress_restricted` | 403 |
| `storage_attached_during_archive` | 409 |